IAM roles, the identity and access management grants on a Google Cloud project, are how access is given on Claude Models on Google Cloud (Anthropic managed). The grant is made on the project and not on an individual workspace, so a role applies to all of the project's workspaces. Choosing a workspace is a separate matter handled by each request, which names its workspace in the base URL.